`event.input` on an `agent.custom_tool_use` event carries the arguments for a custom tool in Claude Managed Agents (beta). The Claude Agent SDK dispatched such calls automatically, but here your client calls the function and reports the output. In Python, with a local `get_weather` function:

```python
result = get_weather(**event.input)
client.beta.sessions.events.send(
    session.id,
    events=[
        {
            "type": "user.custom_tool_result",
            "custom_tool_use_id": event.id,
            "content": [{"type": "text", "text": result}],
        }
    ],
)
```